Enrollment links for Anthropic's Verification Portal aren't something every Claude Platform developer has to create. They exist so an end customer can link their user profile to their own Anthropic organization and use a program, such as the Cyber Verification Program, through your platform. Two situations let you leave the step out: no end customer of yours needs an Anthropic program through your platform, or enrollment link creation isn't enabled for your organization.